# Migration checklist: adding Managed Agents to a traced Amazon Bedrock service

Suppose a Python support-ticket service calls the Messages API through Amazon Bedrock. It already uses SDK tracing, in which the Anthropic SDK emits OpenTelemetry spans inside the application and the application's exporter forwards them. The team now wants to hand long tickets to Managed Agents and keep its traces.

**1. Confirm what works today.** Amazon Bedrock supports SDK tracing for the Messages API on all models. So do Amazon Bedrock (bedrock-runtime), Claude Models on Google Cloud (Google managed), and Microsoft Foundry. For this group of four, the Messages API is the only API with listed support.

**2. Rule out a sideways move.** Switching between Amazon Bedrock and Amazon Bedrock (bedrock-runtime) changes nothing here, because neither lists SDK tracing for Managed Agents.

**3. Pick a platform that covers both APIs.** Among the AWS offerings, that platform is Claude Platform on AWS. Outside AWS, the Claude API and Claude Models on Google Cloud (Anthropic managed) also qualify. All three support SDK tracing for the Messages API and Managed Agents on all models, so the existing Messages API calls remain traceable after a move.

**4. Update the SDK.**

```bash
pip install --upgrade anthropic
```

Register the tracer provider before the first call, and check that `ANTHROPIC_OPEN_TELEMETRY` isn't set to `false`.

**5. Set expectations for the new spans.** With Managed Agents, the SDK records the requests that leave your code. When the ticket service sends a customer's follow-up as an event to a session, that request gets an SDK span. What the agent then does in the session, including its model requests and the tools that the API runs, is covered by API tracing, which you set up separately.